**Q: I've had a heavy week in Claude and I'm nearly out of my weekly usage. I was offered a "weekly reset". Will that help, or do I still have to wait days for my usage to come back?**

It will help, and there's no wait. The weekly reset is a type of Claude limit reset, an offer that Anthropic gives from time to time to eligible plans. As soon as you use it, your weekly usage limit returns to full. That sets it apart from the five-hour reset, which refills the five-hour session limit. Your regular weekly reset still happens on its normal day and time afterward, and once you use the weekly reset you can't take it back.